**Of everything that changes when we drop the Claude Skills API beta header, what could actually lose us data?**

Skill deletion. While requests carry `anthropic-beta: skills-2025-10-02`, `DELETE /v1/skills/{skill_id}` returns a 400 error as long as any version of the Skill exists. Once the header is gone, that same request succeeds and takes the Skill and every one of its versions with it.

Go through each place your integration deletes an Agent Skill. If the code counted on that 400 to stop an accidental removal, the stop no longer exists on the API side, and you need to write your own check that runs before the delete request is sent. Migrating is optional, so you can keep sending the header until that check is ready.